**Q: With matter workspaces turned on, where does nda-review in the commercial-legal plugin save its output, and can it see files from our other matters?**

When matter workspaces are enabled, the nda-review skill in the commercial-legal plugin of Anthropic's claude-for-legal repository tells Claude to load the active matter's `matter.md` file for matter-specific context and overrides. Outputs are written to that matter's folder:

```
~/.claude/plugins/config/claude-for-legal/commercial-legal/matters/<matter-slug>/
```

Access to other matters depends on one setting. The skill instructs Claude never to read another matter's files unless `Cross-matter context` is `on`. Without that setting, Claude is told to leave other matters' files unread while it triages the non-disclosure agreement (NDA).